A secret committed to a repository, shipped in client-side code or pasted into a prompt is in a place where a Claude credential should never be. Suspicion of a leak is reason enough to act: disable the key or delete it in the Claude Console. For day-to-day handling, keep each key in a secrets manager and follow a rotation schedule. These practices apply to Developer API keys, the keys that applications send when calling Claude.